Three asterisks, `***`, in the log of a self-hosted Claude Managed Agents server stand in for a secret value. They appear in the record of settings that the server writes when it starts. That record covers the settings that you set and most, though not all, of the defaults, and it says where each value came from. An address taken from the settings file, for example, is logged at startup as `server.addr=0.0.0.0:8400 (file)`.